Four prompt-writing techniques each get their own lesson in the Claude with Amazon Bedrock course on Claude Academy: writing clearly and directly, being specific, giving a prompt structure with XML tags, and supplying examples. A learner looking for any of them should open the section between Prompt evaluations and Tool use, which is named "Prompt engineering".